**Questions and Answers: Pointer, Clock and Phase in VirtualMic**

`VirtualMic` is the C++ virtual microphone class in the Zoom plugin's Windows Video SDK example "Send Raw Audio", found in Anthropic's knowledge-work-plugins repository.

*Where does the class get the object it sends audio through?*
The SDK passes an `IZoomVideoSDKAudioSender*` to `onMicInitialize`, which saves it with `m_sender = sender;`. Later, `onMicUninitialized` clears it with `m_sender = nullptr;`.

*How does the loop keep a steady pace?*
Each chunk is allotted 20 ms. The loop reads `std::chrono::steady_clock::now()` as a chunk begins and again when its work is done. It subtracts the elapsed time from 20 ms and sleeps for the difference, but only if the difference is above zero.

*Why doesn't the generated tone restart with every chunk?*
The `GenerateSineWave` helper remembers its position in a static variable (`SAMPLE_RATE` is 32000):

```cpp
void VirtualMic::GenerateSineWave(char* buffer, int samples, int frequency) {
    short* samples16 = reinterpret_cast<short*>(buffer);
    static int phase = 0;
    
    const double amplitude = 16000;  // ~50% volume
    const double twoPi = 2.0 * 3.14159265358979323846;
    
    for (int i = 0; i < samples; i++) {
        double t = (double)(phase + i) / SAMPLE_RATE;
        double value = amplitude * sin(twoPi * frequency * t);
        samples16[i] = (short)value;
    }
    
    phase += samples;
}
```

Because `phase` is static, it survives between calls. Adding `samples` at the end means the next chunk's time value `t` picks up where the previous chunk stopped.

*How loud is the tone?*
The amplitude is 16000 on 16-bit samples, which the code's comment describes as about 50% volume.